After lunch, users of Dmitri's grant-research agent come back to find that it has forgotten the whole morning. He hosts it with the Claude Agent SDK on containers that shut down when nobody is active, and he had postponed external storage as a nice-to-have.

Dmitri is using the hybrid session pattern, in which ephemeral containers spin down when idle and return with the user, but he is missing its mandatory piece. Transcripts live on the container's local disk by default, so shutting a container down without a `SessionStore` configured loses the transcript with it. The `SessionStore`, an adapter that mirrors transcripts to durable storage, is required for this pattern, not optional.

He should also tune his hosting provider's idle timeout to how frequently he expects users to return, choosing the value from his researchers' actual habits.